**Q: Before we migrate, I need a compatibility list: which Claude models reject a fixed thinking budget from the Java SDK, and which merely discourage it?**

**A:** A fixed budget is what you set with `ThinkingConfigEnabled.builder().budgetTokens(N)`. Its status in the Claude API Java SDK splits into two groups among the 4.6+ models:

- **Removed:** Fable / Mythos 5/5.1/5.2, Opus 4.7+ and Sonnet 5+. A request that carries a budget gets a 400.
- **Deprecated:** Opus 4.6 and Sonnet 4.6.

Both groups should move to adaptive thinking, where Claude determines for itself when to think and for how long. The replacement call on `MessageCreateParams.Builder` is:

```java
.thinking(ThinkingConfigAdaptive.builder().build())
```

Only models older than 4.6 still use the budget as their normal way of enabling thinking.